**One departure, different outcomes for four keys**

An engineer leaves a company and is removed from its Claude Console organization. Afterward, two of the API keys connected to her fail and two still authenticate. Her personal key is dead, and so is the key she made in the Claude Code workspace. A workspace API key in another workspace still works, as does a service account key she created, whose service account has not been archived. No single rule covers all keys when a user is removed, by Admin API call or otherwise: the outcome depends on the key type.